`analyze-sessions.mjs` is the analyzer bundled with Anthropic's session-report skill for Claude Code, and it supplies the data for the skill's usage report. The script lives in the same directory as the skill's SKILL.md file, and the skill tells Claude to run it by its absolute path. In the command below, `<skill-dir>` stands for that directory, and the JSON output is redirected to a temporary file:

```sh
node <skill-dir>/analyze-sessions.mjs --json --since 7d > /tmp/session-report.json
```